One string in the response of the Claude Admin API's Reveal Tunnel Token endpoint holds steady for as long as an MCP tunnel's connection token keeps its current value, and becomes different once that token is rotated. In the example response it starts with `ttkn_`. That string is the `id` field of the `BetaOrganizationTunnelToken` object. The endpoint returning it is deprecated, superseded by `/v1/tunnels` on the Claude API, and due for removal when the migration window ends.